An IT architect at a fashion chain works in Azure and asks how the shopping assistant would sign in there, with a key or with the company's directory identity.

Both work. The deployment guide of the anthropics/commerce-agents repository runs `ShoppingAgent` on Microsoft Foundry by passing an `AsyncAnthropicFoundry` client with the resource name and an Azure API key:

```python
from pathlib import Path

from anthropic import AsyncAnthropicFoundry
from shopping_agent import ShoppingAgentConfig
from shopping_agent_runtime import ShoppingAgent

agent = ShoppingAgent(
    backend=your_backend,
    skills_dir=Path("shopping-agent/skills"),
    config=ShoppingAgentConfig(memory_model="claude-haiku-4-5"),
    client=AsyncAnthropicFoundry(resource="your-resource", api_key="your-azure-key"),
)
```

For Entra ID, pass `azure_ad_token_provider=` instead of the key. The config sets `memory_model="claude-haiku-4-5"` because Foundry takes the name of a deployment in the resource, and the default names match the dateless first-party ids rather than the repository's dated default, `claude-haiku-4-5-20251001`.